# How to Add Your Own Tool to the Cookbook's Async Agent Loop (Python)

The Claude Cookbook's async multi-agent orchestration recipe (June 8, 2026) ships with messaging and subagent mechanics and no domain task. You are meant to watch the order of tool calls first and then drop in your own tools and task.

**1. Install and connect.** The public Anthropic Python SDK and `asyncio` are enough, and any API key works. Run `pip install -qU anthropic`, then:

```python
import anthropic

MODEL = "claude-opus-4-8"  # swap for the newest Claude model available to you
client = anthropic.AsyncAnthropic()  # reads ANTHROPIC_API_KEY from env
```

The unmodified recipe typically finishes in under thirty seconds.

**2. Learn the entry point.** A single function runs every agent as a standard tool-use loop over `client.messages.create` with `max_tokens=2048`:

```python
run_agent(hub, name, system, first_user_turn,
          tools=None, extra_dispatch=None, max_turns=20)
```

It handles `send_message` and `wait_for_message` itself, against `hub`, the shared object that stores each agent's inbox.

**3. Register the tool and its handler.** Passing `tools` replaces the default `BASE_TOOLS` (the two messaging tools), so include them. `extra_dispatch` maps a tool name to an async function that receives the `tool_use` block.

```python
LOOKUP = {
    "name": "lookup",
    "description": "Look up a term in the project glossary.",
    "input_schema": {
        "type": "object",
        "properties": {"term": {"type": "string"}},
        "required": ["term"],
    },
}

async def lookup(block):
    return f"definition of {block.input['term']}"

await run_agent(hub, "lead", system, task,
                tools=BASE_TOOLS + [LOOKUP],
                extra_dispatch={"lookup": lookup})
```

A tool with no handler produces the result `error: no dispatch for lookup`.

**4. Return a string.** After a turn's tool calls, the loop drains the agent's inbox and attaches it with `results[-1]["content"] += hub.render(inbox)`. Peer messages therefore arrive on your tool's result when it is the last call of the turn, and the agent never polls.